The maintainer of a board game rules assistant has considered dropping the OpenAI Python SDK and hand-writing HTTP calls. Her only reason is that she wants Claude Sonnet 4.6 to reason about edge cases, and the SDK offers no argument for that.

She can keep the SDK. It has no `thinking` parameter, but Anthropic's OpenAI SDK compatibility layer reads `thinking` as an extra field in the request body, and Python code supplies it through `extra_body`:

```python
import os

from openai import OpenAI

client = OpenAI(
    api_key=os.environ.get("ANTHROPIC_API_KEY"),
    base_url="https://api.anthropic.com/v1/",
)

response = client.chat.completions.create(
    model="claude-sonnet-4-6",
    messages=[{"role": "user", "content": "Can two pawns share a tile?"}],
    extra_body={"thinking": {"type": "enabled", "budget_tokens": 2000}},
)
```

The budget must be at least 1,024 and lower than `max_tokens` or `max_completion_tokens`, whichever is set. The response will not contain the thinking. On Claude 5 and later models and Claude Mythos Preview, the field is omitted because thinking is already on.